**Turning off a shortened time limit for Claude Desktop SSH sessions**

An administrator who earlier told a Linux host to end Claude Code engines after a short period without a Claude Desktop connection, such as 60 minutes in place of the usual 30 days, can undo that with one deletion. It needs root on the SSH host, and its target is the settings file that carries the limit:

```bash
rm -f /etc/claude-desktop-ssh/settings.json
```